**Experienced with secret stores, newer to this one. In Claude Managed Agents, does an archived vault credential keep hogging its key? I want a fresh credential for the same MCP server URL.**

It doesn't. Archiving through `POST /v1/vaults/{id}/credentials/{cred_id}/archive` purges the secret payload and frees the credential key for a replacement. The key is `mcp_server_url` or `secret_name`; MCP credentials use the former. It remains visible on the archived record, so seeing it there doesn't mean it is still taken, and you can create the new credential with the same value. Archive-and-recreate is also the route for changing structural fields (`mcp_server_url`, `secret_name`, `token_endpoint`, `client_id`), which are locked after creation. Vaults are in beta and require the `managed-agents-2026-04-01` header.